To get Claude Sonnet 5.5 responding without up-front thinking, a request has to meet two requirements. Effort, the control for thinking depth, latency and cost, needs to be `high` or lower, and the thinking setting needs to be the lowest one the model offers. Reaching for `"disabled"` fails with a 400 error, and leaving thinking unset keeps the default, adaptive thinking, where the model picks its own amount of thinking. The setting to send is this:

```
thinking: {type: "between_tools"}
```